A gateway that tracks only per-model limits has no need for batch or web search entries. Claude's Rate Limits API can narrow the response on the server side to a single category, on either the organization list endpoint or the workspace list endpoint, through an optional query parameter named `group_type`. In the Python SDK it is a keyword argument, and the returned object requests additional pages by itself while you loop. With an Admin API key in the environment:

```python
import anthropic

client = anthropic.Anthropic()

rate_limits = client.organization.rate_limits.list(group_type="model_group")

for entry in rate_limits:
    values = {limit.type: limit.value for limit in entry.limits}
    print(entry.group.type, entry.models, values)
```